**`SamplingMessage` after MCP SEP-1577**

`SamplingMessage` is the type of each entry in the `messages` param of the Model Context Protocol (MCP) `sampling/createMessage` request. It used to be one interface with a `Role` and a single text, image or audio content. SEP-1577 (created 2025-09-30; Final, a historical record, with the current specification authoritative) turned it into a union of two role-specific interfaces, each accepting one block or an array.

```typescript
type SamplingMessage = UserMessage | AssistantMessage;

type AssistantMessageContent =
  TextContent | ImageContent | AudioContent | ToolUseContent;
type UserMessageContent =
  TextContent | ImageContent | AudioContent | ToolResultContent;

interface AssistantMessage {
  role: "assistant";
  content: AssistantMessageContent | AssistantMessageContent[];
}
interface UserMessage {
  role: "user";
  content: UserMessageContent | UserMessageContent[];
}
```